Tidying up infrastructure files for a sports-highlights app, an engineer notices the same condition repeated twice in a key's access rules and considers deleting one copy as clutter.

Both copies have to stay. In a key policy for customer-managed encryption keys (CMEK) on Claude Platform on AWS, `aws:SourceArn` belongs on both service principal statements: the one for encryption and decryption and the one for `kms:DescribeKey`.

```json
"ArnLike": {
  "aws:SourceArn": "arn:aws:aws-external-anthropic:*:<AWS_ACCOUNT_ID>:workspace/*"
}
```

Every organization on Claude Platform on AWS shares the service principal `aws-external-anthropic.amazonaws.com`. Naming the principal therefore doesn't single out his organization. The `aws:SourceArn` condition is what limits the principal's access to workspaces in the organization's AWS account, whose ID replaces `<AWS_ACCOUNT_ID>`.